Luis manages his company's Claude settings, but the GitHub organization belongs to the engineering director. Developers say Claude in Slack can't open their repositories, and at `claude.ai/admin-settings/source-control` the organization's row in the **GitHub** section shows **Needs permissions** rather than **Connected**.

For Claude Tag, that status means the GitHub App install is waiting on a GitHub organization owner. An owner clicks **Review permissions** to approve it on github.com.

Luis isn't a GitHub organization owner, so the approval has to come from someone else. The page has a route for his case:

1. Click the **Not the GitHub owner? Send instructions** link.
2. In the dialog that opens, click **Copy message**.
3. Send the copied request to the engineering director, or to another GitHub organization owner.